**Configuration read by `/policy-redraft`**

`/policy-redraft`, a skill of the regulatory-legal plugin in Anthropic's claude-for-legal repository, gets the policy library index and the policy owners from one configuration file:

```
~/.claude/plugins/config/claude-for-legal/regulatory-legal/CLAUDE.md
```

When a value the skill needs is empty, or still reads `[PLACEHOLDER]`, it applies a fallback defined for that case. When the values are populated, the skill tells Claude to say nothing about config.